An organization owner who opens **Usage > Analytics** in the Claude government organization admin portal finds a second tab beside **Overview**. That neighboring tab, which lets the owner pick specific days and group usage by member, product, or model, is called **Breakdown**. Its release status is beta, which is worth knowing before relying on it for reporting.